# Enforcing a restart for installed Claude Desktop updates

Restarting to apply updates that are already installed became a managed setting in Claude Desktop v3.6556.1 (2026-10-22), with a boolean switch and an integer enforcement window. In a local file or bootstrap remote configuration, both live under `autoUpdate.installedUpdateEnforcement`:

```json
{ "autoUpdate": { "installedUpdateEnforcement": { "enabled": "<boolean>", "enforcementHours": "<integer>" } } }
```

With MDM (plist or registry), the switch is `installedUpdateEnforcementEnabled` and the window is `installedUpdateEnforcementHours`.